**What happened to the Max 20x plan? I can't find it under that name.**

It was renamed. Anthropic's Claude changelog entry dated October 30, 2026 announced that the Max 20x plan is now called Ultra. So when you see Ultra in Claude's plan picker, next to Max, that is the plan you knew as Max 20x. The separate Max plan keeps its name. Each plan in the picker is shown with a line describing its usage relative to the Pro plan.